Work in a Claude Managed Agents session can remain open after an error is reported, so a Java client can log the error and should stay on the event stream. Termination is different: it is a signal to leave the loop. In the Anthropic Java SDK, the event to read past is recognized by `isSessionError()`, and the event to break on by `isSessionStatusTerminated()`. The `for` loop over the stream needs SDK 3.3.0 or later.

```java
try (var stream = client.beta().sessions().events().streamStreaming(session.id())) {
    for (var event : stream) {
        if (event.isSessionStatusTerminated()) {
            break;
        } else if (event.isSessionError()) {
            System.out.println("\n[Error]");
        }
    }
}
```